# Draft review: the data-handling section of a nonprofit's Claude policy

**Submitted text**

> We use Claude on the Enterprise plan. Our chats are private and nobody else can ever see them. Approved.

**Comment 1: "nobody else can ever see them" overstates the case.** Under Anthropic's commercial terms, conversations and files in a Team or Enterprise account are, by default, not used to train AI models and not visible to colleagues unless shared. The organization's Primary Owner, of whom there is one, can still export all conversations. Anthropic may also process them for internal processes such as safety-related review, product support or incident response, as its Data Processing Addendum describes. Staff should read all of this.

**Comment 2: the Enterprise disclosure is missing.** On Enterprise, the organization's compliance tools can access conversations through the Compliance API. Claude Academy's nonprofit policy template adds that clause for Enterprise, directly after the export sentence.

**Comment 3: say whether feedback is on or off.** If Claude's feedback buttons are on, add the template's instruction not to submit feedback on conversations that contain client or donor details.

**Comment 4: "Approved" needs names and a date.** The template closes with its own section naming the policy owner, the Primary Owner and the approving executive director, with a date. It commits to a review in 90 days, or sooner if Anthropic changes its data handling or a new system holding client information is connected.

**Suggested access and feedback sentences**

> By default our conversations and files are not used to train AI models and aren't visible to colleagues unless we share them. Our Primary Owner can export all conversations, and our compliance tools can access them through the Compliance API. The feedback buttons are on; don't submit feedback on conversations that contain client or donor details.

Where this wording differs from the organization's agreement with Anthropic, the agreement governs.